**Q: Redshift Data API over raw HTTP: what URL, method and headers?**

According to the redshift-api skill in Anthropic's claude-tag-plugins repository, the Amazon Redshift Data API endpoint is `https://redshift-data.${AWS_DEFAULT_REGION}.amazonaws.com/`, with the region filled in from `AWS_DEFAULT_REGION`. Every call is `POST /`, so the method and path stay the same for all actions. The action is named in the `X-Amz-Target` header, in the form `RedshiftData.<Action>`, and the `Content-Type` header is `application/x-amz-json-1.1`. A call to the `ExecuteStatement` action, for example, carries these two headers:

```
Content-Type: application/x-amz-json-1.1
X-Amz-Target: RedshiftData.ExecuteStatement
```